Claude Platform's Pricing page, which holds the full price list, shows batch discounts among its figures. That makes https://platform.claude.com/docs/en/about-claude/pricing the reference to open when working out what a batch workload on Claude will cost. For Claude Sonnet 5, the Batch API discount is 50% on both input and output, applied to base prices of $2 per million input tokens and $10 per million output tokens.